Swapping the CA certificate on an MCP tunnel (Claude Platform, research preview) without an outage depends on overlap and order. The replacement is registered first, the proxy in your network is redeployed with its new key pair, and traffic is checked before the old certificate is touched. Overlap is possible because each tunnel holds up to two active certificates. The last step in the Claude Console is **Revoke** on the outgoing certificate's row, after which it stays visible marked **Revoked**.